Numbers and adjectives are resolved differently when a Claude API user asks for Sonnet. A number picks its own ID: "sonnet 5" gives `claude-sonnet-5`, "sonnet 5.5" gives `claude-sonnet-5-5`, and "sonnet 5.6" gives `claude-sonnet-5-6`. An adjective attached to Sonnet, whether cheapest, newest, latest or another attribute, always lands on Claude Sonnet 5.6, `claude-sonnet-5-6`. The word "balanced" on its own lands there too.